**Documenting when to call an MCP tool and what comes back**

To say when a tool fits, what it accepts, what it returns and how it fails, the mcp-builder Node/TypeScript guide (anthropics/skills, v1 of `@modelcontextprotocol/sdk`) puts everything in one string. Its sample search tool states that it "does NOT create or modify users, only searches existing ones." It points to another tool for creation, documents parameter types, meanings, ranges and defaults, comments each field of the JSON output, and quotes its messages for a 429 status and an empty search. These parts are headed Args, Returns, Examples and Error Handling, and they make up the tool's `description`.

```
Examples:
  - Use when: "Search for John's account" -> params with query="john"
  - Don't use when: You need to create a user (use example_create_user instead)
```